**AI Companion in the Zoom Meeting SDK is read-only**

The Zoom Meeting SDK gives an app read-only access to AI Companion, the set of in-meeting AI features made up of Query, Smart Summary and Smart Recording. According to the meeting-sdk reference in the Zoom plugin for Claude (`anthropics/knowledge-work-plugins`), an app "Cannot enable/disable features via SDK". The controllers can check status and available features. On Android, for example, `InMeetingAICompanionController` offers `isAICompanionEnabled()`, `getAvailableFeatures()` and `isFeatureAvailable(...)`, and each of these reports state without changing it.